A nightly pipeline at a logistics company hammers its shipment-tracking MCP server with concurrent calls. One morning Tomasz, the release engineer, reads a summary full of errors beneath a green check mark. The MCP Inspector CLI behaved as designed: a `--load` run that completes exits `0` whatever its error rate, unless a threshold or a baseline is set.

Giving the run something to breach is the fix. This command sets a p99 latency threshold of 250 ms, with `<server>` standing for the server's command, URL or config entry:

```bash
mcp-inspector --cli <server> --method tools/call --tool-name track \
  --tool-arg id=A1 --load --load-concurrency 20 --load-duration 30 --load-max-p99 250
```

Breaching a threshold or a baseline budget exits `10`. The CLI prints the summary first, and the JSON error line on stderr names the failed check in its `code` field, for example `load_p99_exceeded` or `load_regression`.